**How Claude answered the Earth–Mars distance question**

Asked how far Mars is from Earth, Claude stated a current distance in three units: 2.078 astronomical units, 3.109×10^8 kilometers and 193.2 million miles. The exchange comes from the April 3, 2024 Claude Cookbook recipe on the Wolfram Alpha LLM API, which uses the Python `anthropic` SDK and sets `claude-haiku-5-5` as the model, and the figure belongs to that particular run. Claude drew it from a lookup that also supplied unit conversions and light travel time. The lookup went through the `wolfram_alpha` tool, whose output marked the distance as the "Current result".